**Setting up CloudTrail alerts for control-plane changes on Claude Platform on AWS. What falls in that bucket?**

CloudTrail labels control-plane operations as Management events, and seven groups of Claude Platform on AWS actions carry that label: vault, webhook, workspace, external key, telemetry destination, compliance, and rate limit increase request actions.

Two reasons put them there. Vault and webhook actions hold secrets, namely vault credentials and webhook signing secrets, and benefit from default-on audit logging. The other five groups are organization-scoped control-plane operations. Anything outside these seven groups, such as inference or file actions, is classified as a Data event, so an alert built on Management events won't see it.